What a household's tax picture actually looked like in its most recent filed year, together with the tax law that applied, is gathered from an estate platform such as Wealth.com. The actuals include filing status, adjusted gross income, taxable income, federal and state income tax, capital gains, dividends and deductions. Alongside them come that year's federal and state bracket tables and other constants the report holds, like a standard deduction or capital-gains breakpoints. Anthropic's Claude for Financial Advisors plugin assigns this work to Step 3 of its `estate-and-tax-brief` skill.